**When a marked-up file comes out with gaps**

Diego's script for an engineering consultancy marks the passages Claude referred to in a PDF specification. One output file had fewer marks than the answer had references, and nothing in the log explained why.

A Claude API citation to a PDF names pages and quotes the passage in `cited_text`. Locating that passage is left to a third-party library such as PyMuPDF, and its `page.search_for` call may find no match on a given page. The Python code in the Claude Cookbook's Citations notebook does not assume a match. It tests the result and prints a message either way:

```python
text_instances = page.search_for(text_to_find.strip())
if text_instances:
    print(f"Found cited text on page {page_num + 1}")
    for inst in text_instances:
        highlight = page.add_highlight_annot(inst)
        highlight.set_colors({"stroke": (1, 1, 0)})
        highlight.update()
else:
    print(f"{text_to_find} not found on page {page_num + 1}")
```

Here `text_to_find` is the cleaned `cited_text`, and `page_num` is the 0-based page index.